Finding which parts of a business ran ahead of expectations and which fell behind requires cutting a quarter's results several ways. Four cuts are specified: business segment, which applies only to multi-segment companies; geography; product category; and sales channel, meaning retail, wholesale or e-commerce. Alongside the winners and laggards, the analysis notes trends versus earlier quarters and management's outlook commentary area by area. In the earnings-reviewer plugin from Anthropic's financial-services repository, this work is Step 6 of the earnings-analysis skill.